**Q: While a reply is still streaming, can I peek at the half-built message from elsewhere in my code? I'd also like the conversation's messages and whatever handles cancellation. This is the Anthropic TypeScript SDK.**

All three are available on the `MessageStream` that `anthropic.messages.stream()` returns. `.currentMessage` gives the current state of the message being accumulated, or `undefined` if there is no such message, so check it before use. `.messages` is a mutable array of all messages in the conversation. `.controller` is the underlying `AbortController` for the runner, and calling `.controller.abort()` is equivalent to calling `.abort()` on the stream.

```ts
const partial = stream.currentMessage;
if (partial !== undefined) {
  console.log(partial);
}

console.log(stream.messages.length);
stream.controller.abort();
```